Grace manages four engineers at a clinic-scheduling startup and is writing a short how-to for a guided feature-building workflow they just adopted in Claude Code. She noticed some people type vague requests, skim the results and try to jump ahead to coding.

The tips in the README of Anthropic's Feature Development Plugin (feature-dev), which runs through the `/feature-dev` command, give her the content. Users should be specific in the feature request, since more detail means fewer clarifying questions. They should review what the plugin's agents return (`code-explorer`, `code-architect` and `code-reviewer`), because those outputs hold insights about the codebase. They should not skip any of the seven phases: the README says each one builds on the previous one and serves a purpose. Grace turns these into three lines in her guide, with a detailed sample request at the top.